`@JsonProperty(required = false)` doesn't make a property optional in Claude structured outputs with the Java SDK. The Claude Java SDK ignores the `false` value of this Jackson annotation, because JSON schemas that it derives from Java classes always mark all properties as required. Both properties below are required in the resulting schema:

```java
static class Book {

    public String title;

    @JsonProperty(required = false)
    public String genre;
}
```